Thirty lines of a library-cataloging script do nothing but ask for a chunk of past jobs, remember the position, and ask again until nothing is left. The jobs are Message Batches, which are arrays of Claude requests submitted together.

The chunks exist because Claude API list methods are paginated, meaning that results come back in pages. The bookkeeping, however, is already built into the Anthropic Python SDK under the name auto-pagination. An ordinary `for` statement over the list call walks through the items on every page, and the SDK requests another page whenever the loop needs one.

```python
from anthropic import Anthropic

client = Anthropic()

all_batches = []
for batch in client.messages.batches.list(limit=20):
    all_batches.append(batch)
print(all_batches)
```

After the loop ends, `all_batches` holds the batches from all pages, so the script's position tracking can be removed.